One-line photo captions are all that a real estate listing tool needs from Claude Haiku 5.5 (`claude-haiku-5-5`). Its developer never asked for reasoning, yet some responses hold an extra block ahead of the caption.

That block is a `thinking` block. Claude Haiku 5.5, Claude Opus 5 (`claude-opus-5`), and Claude Sonnet 5 (`claude-sonnet-5`) all use adaptive thinking, where Claude determines when and how much to think, if a Messages API request omits the `thinking` parameter. All three turn it off with `thinking: {"type": "disabled"}`. On Claude Haiku 5.5 and Claude Opus 5, send `disabled` at `high` effort or below, with `effort` set in `output_config`.

```python
import anthropic

response = anthropic.Anthropic().messages.create(
    model="claude-haiku-5-5",
    max_tokens=1024,
    thinking={"type": "disabled"},
    output_config={"effort": "low"},
    messages=[{"role": "user", "content": "Caption: sunny kitchen, oak island."}],
)
```

This Python SDK request wouldn't carry over to Claude Sonnet 5.5, where `disabled` returns a 400 error.